A backend engineer has been handed an internal screen to build and has just installed a design add-on for Claude. He is unsure how to switch it on and wonders whether he needs to learn a special command.

The add-on is Frontend Design, a plugin in the Claude marketplace, and its listing gives a short answer: ask Claude to build a frontend interface and the skill activates automatically. A frontend interface is the visible part of an application, such as a dashboard, a landing page or a settings panel. The request itself is the trigger, written in ordinary language. The listing suggests trying prompts like these:

- "Create a dashboard for a music streaming app"
- "Build a landing page for an AI security startup"
- "Design a settings panel with dark mode support"

The engineer can describe his own screen in the same way.